# What changes and what stays fixed in a Java file upload

Every upload through the Anthropic Java SDK shares one skeleton. `MultipartField`, the class through which SDK methods accept files, wraps the content. That field goes into `FileUploadParams`, and `client.files().upload(params)` returns a `FileMetadata`.

```java
import com.anthropic.core.MultipartField;
import com.anthropic.models.files.FileMetadata;
import com.anthropic.models.files.FileUploadParams;

FileUploadParams params = FileUploadParams.builder().file(field).build();
FileMetadata fileMetadata = client.files().upload(params);
```

Only the construction of `field` varies. Each variant starts from `MultipartField.<InputStream>builder()` and ends with `build()`:

| Content lives in | `value(...)` | `filename(...)` | `contentType(...)` |
|---|---|---|---|
| A PDF on disk | `Files.newInputStream(Paths.get("/path/to/file.pdf"))` | not set in this pattern | `"application/pdf"` |
| A remote URL | `URI.create("https://example.com/path/to/file").toURL().openStream()` | `"document.pdf"` | `"application/pdf"` |
| Memory | `new ByteArrayInputStream("content".getBytes())` | `"document.txt"` | `"text/plain"` |

The value column always holds an `InputStream`. A local path is opened with `Files.newInputStream`, a URL is opened with `openStream()`, and a byte array is wrapped in a `ByteArrayInputStream`.

Written out in full, the row for a PDF on disk becomes:

```java
MultipartField<InputStream> field = MultipartField.<InputStream>builder()
    .value(Files.newInputStream(Paths.get("/path/to/file.pdf")))
    .contentType("application/pdf")
    .build();
```

Switching to the URL or in-memory row means replacing the stream, adding the `filename(...)` call, and setting the content type from the table. The `FileUploadParams` and `upload` lines stay untouched.